**Open Claude Console** is the button to click before following Claude Console links when setting up Enterprise Frontier Safeguards (beta) on Claude Models on Google Cloud (Anthropic managed). Find it by going to Claude Platform in the Google Cloud console, selecting your project and selecting **Anthropic managed**. Links otherwise open in whatever Anthropic organization your browser is signed in to. Verify under **Settings** > **Organization**: **Google Cloud project number** must show the project's number, not its ID, and a missing row probably means another organization.